**`LegacyAPIResponse`, `.text` and `.content` on raw responses**

`LegacyAPIResponse` annotations have to be replaced in code that moves to the `anthropic` Python SDK 1.x, and the objects returned through `.with_raw_response` are read differently too. On every raw response, sync or async, the `.text` attribute becomes the method `.text()` and `.content` becomes `.read()`. Async results add one more rule: `parse()`, `json()`, `text()` and `read()` each need `await`.

```python
# response: a sync .with_raw_response result
text = response.text()   # 0.x: response.text
data = response.read()   # 0.x: response.content
```